**Q: Claude Sonnet 5.6 has a lower per-token price than Claude Sonnet 4.6, so I can multiply my current token counts by the new rate, right?**

That estimate would come out too low. The price per token is lower, but the same text produces about 30 percent more tokens on Claude Sonnet 5.6 than on Claude Sonnet 4.6, so your old counts don't carry over.

Behavior differs too. The biggest change is that thinking is always on in Claude Sonnet 5.6, even when a request doesn't ask for it. Three kinds of Messages API settings now return errors: thinking budgets, sampling parameters (`temperature`, `top_p` and `top_k`), and forced tool use (a tool choice of `any` or `tool`). Remove them before you switch.